**Allowed characters in a custom tool name**

*Is `orders.get status` OK as the name of a custom tool in Claude Managed Agents? And is there a length cap?*

That name fails twice: neither the dot nor the space is permitted. In Claude Managed Agents (beta), a custom tool is a tool your own code runs, and its `name` may contain only letters, digits, underscores and hyphens. The length must fall between 1 and 128 characters. The name also has to be unique within the agent, so two tools on one agent can't share it.

Something like `get_order_status` satisfies the character and length rules. If you wrap an MCP server's tools as custom tools, check the server's names against these rules too, because the SDK's MCP helpers keep them as they are.